**Questions and answers on the beta Memory Versions API for Amazon Bedrock**

*Which operations are available for memory versions?*
There are three: list, retrieve and redact. They act on the memory versions of a memory store, and every one of them sits under `/anthropic/v1/memory_stores/{memory_store_id}/memory_versions`.

*Do they all use the same HTTP method?*
No. Listing and retrieving are GET requests. Redacting is the only POST among the three.

*What does the redact request look like?*
Redact a Memory Version names both the store and the version in its path, which ends in the word `redact`:

```
POST /anthropic/v1/memory_stores/{memory_store_id}/memory_versions/{memory_version_id}/redact
```

Here `{memory_store_id}` identifies the memory store and `{memory_version_id}` identifies the version to be redacted.

*Is there a type that says who wrote a version?*
Yes. In the beta Managed Agents API on Amazon Bedrock, `BetaManagedAgentsBedrockMemoryActor` records the writer of a memory version.

*Does that type have one fixed shape?*
It does not, because it is a union, a type whose values take one of several forms. Its members include `BetaManagedAgentsBedrockSessionActor`, `BetaManagedAgentsPersonActor` and `BetaManagedAgentsRoleActor`, along with two more types.

*What should an application do when the actor's `type` is unfamiliar?*
The API reference instructs developers to regard it as an unknown writer. This applies to any `type` value on a `BetaManagedAgentsBedrockMemoryActor` that the application does not know.